**I added `require_auth=scram-sha-256` to our database connection strings for the self-hosted Claude Managed Agents 0.20.0 upgrade, but we have a pooler in the path. Is that enough? And do I edit the Docker Compose string too?**

It's enough only if your database and the pooler both support SCRAM authentication. When either one doesn't, use `sslmode=verify-full` instead.

The rule for an upgrade from 0.18.0 is that every connection string that uses a password has `sslmode=verify-full` or `require_auth=scram-sha-256`. Without one of them, an impostor host can collect your database password.

Leave the Compose stack's own connection string as it is, because it needs no change. Check each of the other strings that use a password.